Before you point an agent at a project that accepts outside contributions, read the skill files that the project ships. A hostile edit in one of them is more than stray text, because a Claude Managed Agents (beta) session hands the agent tools such as `bash` for shell commands and `web_fetch` for URLs, and injected instructions gain real capability from them. The folder to audit is `.claude/skills/`, and the time to do it is ahead of the mount, as the platform itself performs no review.